**Q: We run a lot of traffic through the Claude API. Will our audit feed get an entry every time one of Anthropic's safety classifiers scans a request?**

No. Access Transparency, the feature that reports Anthropic personnel's access to your data through the Compliance API Activity Feed, writes `anthropic_access` events for human access only. Anthropic's automated safety systems and classifiers keep processing your content as part of normal operation, and none of that processing produces an `anthropic_access` event.

After a classifier runs on a request, an `anthropic_access` event shows up only if a human reviewer subsequently views the content. The number of these events therefore reflects manual views of your covered prompts and responses. It tells you nothing about how often classifiers ran.